**I added the Intuit QuickBooks plugin to Claude, but it never asked for my login. When does it link to my books? And what about my friend, who has never used QuickBooks?**

The connection happens the first time you use the plugin. When Claude asks you to connect QuickBooks, you do three things: sign in with your Intuit account, choose the company you want to use with Claude, and select the permissions you want to grant.

Someone who is new to QuickBooks can ask Claude to help create an account. Intuit QuickBooks in Claude is available in the United States for all Claude plans on web and desktop.